**Troubleshooting Claude Code after the May 28–29, 2026 releases**

**Text is garbled in the editor's terminal.** Run `/terminal-setup`. Claude Code 2.1.157 (May 29, 2026) changed it to disable GPU acceleration in the integrated terminals of VS Code, Cursor, and Windsurf, to prevent garbled rendering.

**The "bash commands will be sandboxed" banner is gone.** Version 2.1.157 removed that startup banner. Sandbox status still showed in `/status` and whenever a command was blocked, so check `/status`.

**An MCP server is listed as `⏸ Pending approval`.** Version 2.1.154 (May 28, 2026) changed `claude mcp list` and `claude mcp get`. With piped output, they previously auto-approved and connected to unapproved servers from `.mcp.json`. After the change they displayed this label, which means the server has not been approved.

**Typing "workflow" starts a dynamic workflow.** A dynamic workflow is a background run in which Claude coordinates many agents. On 2.1.157, the "Workflow keyword trigger" setting in `/config` stopped the word from triggering one, and pressing backspace immediately after the keyword dismissed the request as alt+w did, without deleting a character.

**Typing "workflow" no longer starts one.** Version 2.1.160 (June 2, 2026) changed the trigger keyword from `workflow` to `ultracode`. Use the new keyword or ask in your own words.

**Several browsers are connected to Claude in Chrome and you need a specific one.** Version 2.1.154 added a choice: open `/chrome` → "Select browser…", or pick in the chat when a browser action runs with multiple browsers connected.